Reasoning vanishes from a real-estate listing writer one turn late. A session runs on Claude Fable 5.1, drops to an older model that can't read its thinking for a quick caption (the code reworded an earlier message on that turn), then returns to Claude Fable 5.1, where `prefix_binding_mismatch` appears although nothing changed on that turn.

The cause is the earlier rewording. On the caption turn, the Claude API's model check dropped the `thinking` blocks before the prefix check, which verifies that the conversation before a block is unchanged, could judge them. The edit stayed in the history. The next Claude Fable 5.1 turn reads those blocks, checks them, and reports an ordinary prefix break. What the app sees depends on `prefix_mismatch_behavior`:

- `"drop_block"` mode: a `prefix_binding_mismatch` drop.
- `"error"` mode: a 400.

The fix belongs on the caption turn: stop rewording earlier messages.